Marta administers Slack tooling for a company where Claude already queries Snowflake in every channel through one shared account. The finance team wants Claude to use a separate warehouse account in `#finance`, while every other channel keeps the old one.

Claude Tag, which lets Claude act in team tools from Slack channels, supports a different credential for a single workspace or channel. Marta needs the **Owner** role or the **Claude Tag Admin** permission. In **Organization settings > Claude Tag**, she opens the page for `#finance` and connects the service there. Under **Connect new**, Snowflake shows **Connect a different** *service* **credential** beneath its name.

Since `#finance` inherited Snowflake from its workspace or from **Slack**, Claude uses the new credential there in place of the inherited one. Had the channel already held its own Snowflake credential, the new one would replace it.